**Handover note for the next owner of our Claude Compliance API access**

You are taking over the credentials that our security tooling uses to read Claude activity. The Compliance API is Anthropic's set of endpoints under `/v1/compliance/*` for auditing activity and retrieving or deleting content. We are a Claude Enterprise organization that sends requests to `https://api.anthropic.com` with a key in the `x-api-key` header.

If you ever set this up again, the order matters. The Compliance API is enabled for the organization first, and a key is created afterward. Two kinds of key exist: a Compliance Access Key, which has scoped permissions, and an Admin API key.

The Activity Feed, the list of activity events at `GET /v1/compliance/activities`, accepts either kind. A key that carries `read:compliance_activities` can retrieve, filter, and paginate it.

Our other jobs run only with a Compliance Access Key that carries the relevant scope:

- Reading chat content, files, and project attachments.
- Deleting chats, files, and projects on demand.
- Listing the sessions that users run in Claude apps and agents, such as Cowork and Claude Code, and fetching the transcripts.

Session transcripts work with an existing Compliance Access Key, so that job does not need a different type of credential. These content endpoints serve Claude Enterprise data only.

Every job also sends an `anthropic-version` header set to an available API version, currently `2026-10-21` in our scripts. Keep it on each request, since that lets the same code work on every endpoint. This cURL call checks that a key can reach the feed:

```bash
curl --fail-with-body -sS \
  "https://api.anthropic.com/v1/compliance/activities?limit=1" \
  -H "x-api-key: $ANTHROPIC_COMPLIANCE_ACCESS_KEY" \
  -H "anthropic-version: 2026-10-21"
```